A travel-booking developer named Tomás has an agent juggling three open pages: flights, hotels and a map. He needs a picture of the hotel page and its list of requests, even when another page is in front.

In the Claude Messages API's browser toolset, both `screenshot` and `read_network` accept exactly one input, `tab_id`. It is optional, it may be a string or null, and it names the tab to act on. When it is omitted, the call acts on the active tab.

So an empty input works on whichever tab is active:

```json
{}
```

To reach the hotel page, the input carries that tab's identifier in `tab_id` instead. The `new_tab` tool, which opens a new empty tab, returns a `tab_id`. Neither `screenshot` nor `read_network` has any other input for Tomás to handle.